A 1,024-bit RSA key is too small for a server certificate that you issue for an MCP tunnel in Claude Enterprise, because the lower limit for RSA is 2,048 bits. Choosing ECDSA instead is allowed, provided that the named curve is P-256, P-384, or P-521. Those two alternatives make up the server certificate key requirement, which concerns only server certificates that you issue.